The Tineo plugin in the Claude marketplace includes a set of tools for managing friends: friend_request_send, friend_request_accept, friend_request_decline, friend_request_resend, friend_requests_pending and friends_list. Tineo is a travel-planning service in which users organize and share plans with friends, and connecting it to Claude requires a Tineo account.